A finance analyst reconciling her team's Claude token reports notices that some requests containing old thinking blocks show fewer input tokens than she expected. She asks a developer whether those blocks were counted.

The answer depends on what happened to each block, and the beta Messages API (`POST /v1/messages`) shows it in the response's `input_transformations` array. That array requires the header `anthropic-beta: thinking-binding-controls-2026-08-01`. A block that failed a binding check and was removed from the prompt appears as `thinking_dropped`, and it does not count toward `usage.input_tokens`. A block that failed the conversation check but was left in place appears as `thinking_mismatch_allowed`, and it does count. The developer can log the array next to `usage` for each request. Without the header, the API can still remove blocks without reporting them, leaving the analyst no record of the removal.